**Q: I approve permission prompts in Claude Code all day. Before switching to auto mode, can I find out how many of them it would have taken off my hands?**

The `/insights` report may tell you. `/insights` analyzes your recent Claude Code sessions on this machine and writes an HTML report about how you work, and that report can include an estimate of how many permission prompts auto mode could have handled across those sessions.

Two conditions apply. Auto mode has to be available to the session, and your recent sessions must have mostly run without it. Even then the report can include the figure rather than always showing it, and the number is an estimate.